**One of our Claude Enterprise members needs a different cap from the rest of her seat tier for a while. How do I give her one, and what happens when I undo it?**

Set a per-user override with the Spend Limits API, using `POST /v1/organizations/spend_limits`. The override pins her to the limit you specify, whatever her group, seat tier or organization default would have given her.

To undo it, call `DELETE /v1/organizations/spend_limits/{spend_limit_id}` on the override. She then returns to her inherited limit. If there is no limit for her to inherit, deleting the override leaves her unlimited. Reading `GET /v1/organizations/spend_limits/effective` afterward confirms where she landed. The `POST` and `DELETE` calls need an Enterprise Admin API key with `write:spend_limits`, and the `GET` needs `read:spend_limits`.